**`e.surface` and `Svg` in a Claude Code mod**

`e.surface` is the value that a Claude Code mod checks to draw something else in the terminal when its pane normally shows an `Svg`. Here `e` is the event passed to the mod's `ui.render` hook. The check matters because `Svg` draws SVG documents in the Desktop app and the VS Code extension, while a pane that returns only an `Svg` opens empty in the terminal. After checking `e.surface`, the mod returns a different element tree for the terminal.